The Gemini MCP plugin connects Claude to the public market data of Gemini, the digital-asset exchange. One connection is enough to give the assistant real-time access to live prices, tickers, order books, candles and trade history. According to the plugin's listing in the Claude marketplace on claude.com, this data extends across both spot and derivatives.